The side-by-side review is a fallback for Claude API projects that have no eval, meaning no test of answer quality. It takes a sample of real inputs and lays the outputs from before a latency change next to the outputs from after it. The check is cheap, but it does not replace an eval. Every result it accompanies is still labeled "quality not checked", and the findings are reported as directions in which the wait seems to move, never as wins.